A scheduled job is a typical unattended run, with no person present to respond when Claude Code asks for permission. Here, a non-interactive `claude -p` command updates dependency pins and runs tests in auto mode, the permission mode that hands the review of most actions to a classifier:

```bash
claude -p "Update the dependency pins and run the tests" --permission-mode auto --permission-prompts none
```

The final flag, `--permission-prompts none`, is the one to pass whenever prompts would have nobody to answer them.